**Create External Storage (Claude API, beta)**

Create External Storage is one of the Claude API's beta organization endpoints. It registers a bucket that lives in the organization's own cloud account:

```
POST /v1/organizations/external_storage
```

Registration does not verify the bucket. The new External Storage is saved with the status `pending_configuration`, and verification takes place later, when the storage is activated through the separate Activate External Storage endpoint.